High confidence that a Claude prompt is reliable comes at the price of extra effort and expense at the start. The developer obtains a score for the prompt, revises it according to objective data, and continues iterating. The mechanism that produces the score is an evaluation pipeline, and using one is more demanding than informal checks such as trying the prompt once or a few times.